Two colleagues at a design studio compare notes in mid-August 2026. One has the new browser panel that carries her work over to the Claude apps; the other, who pays for a Pro plan, does not see it yet and assumes something is broken. The difference came from the rollout schedule. When Anthropic announced on August 12, 2026 that the Claude in Chrome side panel had become a Claude Cowork session, the new panel was available that day on Max and Team plans. Pro users were getting it gradually, over the following weeks. The colleague on Pro was simply later in the rollout, while anyone on a Max or Team plan could use the Claude Cowork side panel from the day of the announcement.